Platform credentials replace Anthropic-style keys for two kinds of organization that read the Compliance API Activity Feed or call the Safety Cases API. Neither kind creates a Compliance Access Key or an Admin API key. One sends requests to its platform's base URL, and that is Claude Platform on AWS. The other uses its platform's base URL without the workspace, and that is Claude Models on Google Cloud (Anthropic managed).